# Implementation plan: covering all 17 computer use members

An application that declares the Claude API's `computer_toolset_20260801` toolset executes every action Claude requests. The toolset has 17 member tools, and grouping them by purpose gives a workable build order.

**Stage 1: observation (3 members).** Build `screenshot`, `zoom`, and `cursor_position` first. `screenshot` receives `{}` and returns an image of the entire display. `cursor_position` also receives `{}` but answers in text, for example `X=512, Y=384`. `zoom` receives two corners, top-left then bottom-right, as `region: [x0, y0, x1, y1]`:

```json
{ "region": [100, 200, 400, 350] }
```

Capture only that rectangle at full resolution, then scale it to fit within your normal screenshot dimensions while keeping its aspect ratio.

**Stage 2: clicks (5 members).** These are `left_click`, `right_click`, `middle_click`, `double_click`, and `triple_click`, which share one input shape.

**Stage 3: movement (5 members).** This group holds `mouse_move`, `left_click_drag`, `left_mouse_down`, `left_mouse_up`, and `scroll`. `mouse_move` relocates the cursor to `coordinate: [x, y]` with no click, which is how hovering works. `left_click_drag` performs a press at `start_coordinate`, a drag to `coordinate`, and a release, optionally with modifier keys in `text`. The down and up members exist for drags beyond that pattern. Their input is `{}`, so they act at the current cursor position, which `mouse_move` sets beforehand.

**Stage 4: keyboard and timing (4 members).** Finish with `type`, `key`, `hold_key`, and `wait`.